A developer handed a ticket that says "checkout page is broken" needs specifics, such as the location of rage clicks, the point where a session replay went blank, or the state of the funnel. Calling Pendo's MCP from Claude Code starts a managed agent session in the background that researches such questions and sends back results, according to Zain Lakhani, Pendo's Chief AI Officer. These details are available because Pendo makes everything in its Novus product visible as an audit trail.